**If the Claude pane is set to open with my deck, will it pop up for everyone I send the file to?**

No. Claude for M365 can write an add-in setting called `Office.AutoShowTaskpaneWithDocument` into an Excel, PowerPoint, or Word document. The setting asks Office to open the Claude task pane when the document opens, and it is stored in the file, so it travels with your deck. Microsoft supports automatic opening only for add-ins that are centrally deployed or sideloaded, and only for people who already have that add-in. A recipient without the add-in falls outside that support, as does an install that was neither centrally deployed nor sideloaded.